Monday's task for the Primary Owner at an event-staffing agency is to connect the company's Google Cloud KMS key to Claude Enterprise. The key already has its label, and Anthropic's service account has access.

Customer-managed encryption keys (CMEK) for Claude Enterprise are set up in claude.ai:

1. Under **Organization settings**, open **Data and privacy** and find **Encryption keys**.
2. Click **Add key**, enter a **Display name**, and select **Google Cloud KMS**.
3. Select the checkbox confirming that you have read the CMEK documentation, then click **Continue**.
4. Check that the key has the **Organization label** shown in the dialog box.
5. Paste the full resource name into **Key resource name** and click **Add**.

This can't be undone. The organization gets only one key, which can't be removed or replaced, and deleting it leaves data Anthropic can't recover. Some features turn off or change for every user.